A correction to a plant's data goes through three steps before it takes effect: it is proposed, it is shown, and it is applied only once someone approves it. Writing the code for a fix counts as one decision, and putting the fix into effect counts as another. This is the approval rule in the README of Anthropic's Claude for Manufacturing plugin, kept in the claude-plugins-official repository, which words it as "Nothing is applied without a yes."